At the start of term, a worksheet-sharing platform for teachers uploads thousands of documents for use with Claude. Meanwhile its progress screen keeps listing the stored files, and a tidy-up task removes last term's copies. The developer paced only the uploads and assumed that the other calls were counted elsewhere.

All of these calls go to the Claude Files API, which has one request limit per organization. Upload, list, retrieve, download, and delete operations share it, so the progress screen and the tidy-up task use the same allowance as the uploads. The developer puts all five operations behind one limiter, refreshes the list less often, and runs the deletions at a quieter time.

The Files API limit is separate from the Messages API rate limits, so Messages API requests are paced on their own. The current value is published under Files API rate limits.